After a cleanup, Omar's TypeScript agent stopped using the repository's code-review procedure, while his personal procedures kept working. The only related change was a new line in the Claude Agent SDK options: `settingSources: ["user"]`.

That line explains the symptom. Agent Skills, the `SKILL.md` packages his agent relies on, are discovered through filesystem setting sources, and an explicit `settingSources` list has to name the sources he wants to keep. Including `'project'` keeps project skills and skills from added directories, and `'user'` keeps personal skills. Listing both restores the review skill:

```typescript
const options = { settingSources: ["user", "project"] };
```

The Python option is `setting_sources`. If Omar would rather load skills from a specific path, the `plugins` option does that.